A developer reused the settings from her company's live chat feature, including `stream`, for an overnight job that sends Claude hundreds of lesson plans together. The requests failed, she resubmitted them as they were, and they failed again.

Her job is a Message Batch on the Claude API. When a request in a batch hits an error, its result has the type `errored` and includes an error type. Hers read `invalid_request_error`, which means that something in the request's format or content isn't valid. Examples are a missing `max_tokens` and a field that batches don't support, like `stream`.

Such a request has to be fixed before it is sent again. She removes `stream` from each request's `params` (the fields that go to Claude), confirms that `max_tokens` is present, and puts the corrected requests in a new batch. She doesn't pay for the errored requests.